**Test plan: a pause drill for self-hosted Claude Managed Agents**

Use a disposable agent, since a pause ends its sessions' sandboxes. Each step lists an action during the pause and the expected outcome on a self-hosted Claude Managed Agents server.

| Action | Expected result |
|---|---|
| Create a session, send a message or send a tool confirmation | `400` error, `error.details.error_code` is `agent_paused` |
| Send a tool result alone | Accepted |
| Send a tool result together with an interrupt | Not accepted |
| Fetch a session that hasn't ended | `status` (`Status` in C# and Go) is an object like the agent's, not a string |
| Have an administrator pause the agent after a non-administrator did | The pause becomes the administrator's, and with the built-in roles only an administrator can lift it |

Include every service written with the C#, Java, PHP, Ruby or Rust SDK in the fourth step, because those SDKs can throw an error when code reads the field. For a reference reading, use the Python SDK's beta client, and run it as an administrator, because nobody else sees all the sessions:

```python
client = Anthropic()

agent = client.beta.agents.retrieve("agent_local_011CYm1BLqPXpQRk5khsSXrs")
print(agent.to_dict().get("status"))

for session in client.beta.sessions.list(agent_id=agent.id, include_archived=True):
    print(session.id, session.environment_id, session.status)
```

Finish the drill at the infrastructure level by listing the containers or pods that still run. The `paused` status is drawn from the server's records of the agent's own sessions, so it isn't evidence that every process has ended. For any survivor, check three explanations: the session was terminated, archived or deleted; the worker lost contact with the server; or the work item was force-stopped, an action open to code running in the sandbox itself.